`usage`, as it appears in the `message_delta` event of a streamed Claude Messages API response, holds cumulative token counts. Each figure is a running total and not the amount added since the previous event. The distinction matters because a stream has one or more `message_delta` events, so `usage` values from separate events in the same stream are not meant to be summed.